Now and then, a Java pest-control advice app saves the same answer twice in a customer's history, and once it saved nothing for an opening question. Each case followed a request that Claude declined.

The app streams turns on a message thread, a beta feature that keeps the conversation on the server. In C#, Go, Java, and PHP, the finished response of a streamed turn comes from the SDK's thread helper: `thread.LastMessage`, `thread.LastMessage()`, `thread.lastMessage()`, and `$thread->lastMessage()`, respectively.

A refusal is the exception. The helper doesn't keep a refused turn, so these members still return the previous turn's response, or nothing when the refusal came on a first turn. That accounts for both the duplicate and the blank. The app should watch the stream's events for `stop_reason: "refusal"` and take the refusal from there instead of saving `thread.lastMessage()`.